**The paused session reports `list_cost` of 130. Is 130 a valid new cap, or how much headroom does the update need?**

Go at least one cent higher, so `"131"` ($1.31, since amounts are in cents) or more. When you change the budget on a Claude Managed Agents session (beta), the new `max_list_cost` must be strictly greater than the exact consumed list cost. The reported `usage.list_cost` is rounded to the nearest cent and can sit a fraction below the exact value that the check uses.

Build on the reported usage, not on the previous cap. A session usually pauses a fraction past its cap, because the request that crossed it runs to completion. If the old cap was `"125"`, an update to `"126"` would be rejected here with a 400 error.